Farida has just taken over as administrator of her nonprofit's Anthropic organization. Her predecessor's notes say that the organization "trusts tokens from the build system", and she wants to know where that trust is written down and which standard it follows.

In the Claude API, the record is a federation issuer. It captures an external identity provider (IdP) that the organization trusts for the RFC 7523 jwt-bearer grant. The provider is an OIDC identity provider, and the record's `issuer_url` must match the `iss` claim of the JWT exactly.

Farida can read the record with the beta Get Federation Issuer endpoint, `GET /v1/organizations/federation_issuers/{federation_issuer_id}`, using the `fdis_...` ID from the notes. The response is a `BetaFederationIssuer` object. She needs an OAuth access token with the `org:admin` scope, from `ant auth login --scope org:admin` or a workload identity federation rule, and an Admin API key will not be accepted.